Upgrading an outdated Anthropic Python SDK for the Code with Claude building-blocks programs takes one command, `pip install -U anthropic`. The README in the building-blocks folder of Anthropic's cwc-workshops repository prescribes it for one situation: the setup script reports that the installed SDK is too old. That script, run as the last step of the one-time setup, is `check.py`.

```bash
pip install -U anthropic
python check.py
```